**Can I just ask Claude whether it has access to a tool?**

*My approach has been to ask Claude, "Can you send email?" and trust a yes. That settles it, doesn't it?*

A yes from Claude doesn't settle it. Claude can sometimes hallucinate its capabilities, meaning it may assert an ability it lacks while attempting to be a helpful assistant. Its own statement is therefore not reliable evidence of access. The deciding factor is whether the tool or software has been explicitly integrated. When it has not been, Claude has no access to it, even if it claims otherwise. For email, word processors, file transfers, or any other software, look at whether an explicit integration exists instead of going by Claude's answer alone.